**A vendor sends us a nightly `export.zip`. Can a Claude agent open that itself?**

It can. Claude Managed Agents (beta) lets you mount archives such as `.zip` and `.tar.gz` in a session's sandbox, and the agent extracts them using bash. This Python SDK example assumes that `client`, `agent` and `environment` already exist:

```python
file = client.files.upload(file=Path("export.zip"))

session = client.beta.sessions.create(
    agent=agent.id,
    environment_id=environment.id,
    resources=[
        {"type": "file", "file_id": file.id, "mount_path": "/export.zip"},
    ],
)
```

The archive appears at `/mnt/session/uploads/export.zip`. That mounted copy is read-only, so the agent reads it there and writes what it extracts to new paths in the sandbox. The upload step differs on Amazon Bedrock, where sessions get files without the Files API.